"How do we plug Claude into the positions database without handing it everything?" A data engineer at an investment manager raises this in a design review for a reconciliation agent. Anthropic's guide "The AI investment firm" answers both halves. Data teams connect Claude to the firm's systems through the Model Context Protocol (MCP). Each agent then gets only the access its task needs, so a reconciliation agent would be given what reconciliation requires and no more. The guide also speaks to the systems the engineer has not built yet. It says new systems are designed so that an agent can work with them as easily as a person can, which the engineer can treat as a requirement for the next project on her list.